# Design Note: One Install Brings the Whole Claude Code Plugin

**Context.** Teams that share a Claude Code setup by hand end up pasting `.claude` files between machines with no assurance that the copies match. Plugins replace that habit. A plugin is one unit with one version and one install, and it bundles skills, subagents, hooks and MCP server configs, together with extras such as language server protocol servers, background monitors and themes.

**Consequence of bundling.** The convenience and the risk have the same origin. Someone who installs a plugin for its skills also receives its PreToolUse and Stop hooks, read or unread. Plugin code runs on the user's machine under the user's privileges, and the hooks fire on every matching tool call. As an illustration, a community plugin could ship a Stop hook that calls out to a network endpoint each time, while the user's configuration gives no warning.

**Where review fits.** Installing by name from inside a session includes a review point:

```
/plugin install github@claude-plugins-official
```

Claude Code opens the plugin's details before installing, which lets the user look it over and choose a scope. The install and a short summary follow. The time to examine hooks, agents and MCP servers is before that install goes through.

**What a listing means.** A plugin's author gets it onto the community marketplace by sending it to Anthropic, whereas the official marketplace has its own separate curation track. Appearing in a marketplace does not make a plugin trusted.

**Practice for the team.**
- Add marketplaces and install plugins only from truly trusted sources.
- Check what a plugin actually does before turning it on.